**Building a research bot that runs dozens of web searches per session. Once Claude has read a result, it just sits in the prompt. What's the fix?**

Use the `clear_tool_uses_20250919` strategy of context editing, a beta feature of the Claude API. It clears tool results when the conversation context grows beyond a threshold that you configure. Agentic workflows with heavy tool use are its best fit, because older results such as search results or file contents are no longer needed after Claude has processed them. In the Python SDK, naming only the strategy type leaves the other options at their defaults:

```python
response = client.beta.messages.create(
    model="claude-opus-5-6",
    max_tokens=4096,
    messages=[{"role": "user", "content": "Research recent battery breakthroughs"}],
    tools=[{"type": "web_search_20250305", "name": "web_search"}],
    betas=["context-management-2025-06-27"],
    context_management={"edits": [{"type": "clear_tool_uses_20250919"}]},
)
```